An online tutoring service uses Microsoft Foundry (hosted on Azure). Students send everything from spelling checks to multistep algebra problems, and the developer needs a model shortlist for handling both without a fixed reasoning allowance.

Adaptive thinking fits mixed traffic like this. Claude weighs how complex each input is, so a factual question can get no thinking block while a multistep problem gets a long one. With Azure hosting on Microsoft Foundry, seven models support it through the Messages API:

1. Claude Opus 5.5
2. Claude Opus 5
3. Claude Opus 4.8
4. Claude Sonnet 5.6
5. Claude Sonnet 5.5
6. Claude Sonnet 5
7. Claude Haiku 5.5

The developer chooses from these seven and sets `thinking` to `{"type": "adaptive"}` in the request. The tutoring app's code must handle responses both with and without thinking blocks.